A graduate student in statistics is preparing for a career fair and has noticed a finance company among the businesses using Anthropic's models. She wants to know what the company does and why an AI tool would matter to it. The company is Jane Street, a global trading firm. It builds the models, strategies and systems that price and trade a wide range of financial instruments. Anthropic's customer case study, titled "Frontier intelligence a trading firm can trust," says the firm's edge depends on two things: the quality of its quantitative research and the speed of that research. The case study describes Claude's effect in the same terms, naming higher research throughput as the payoff of Jane Street's deployment.